The finance-tools developer at a veterinary clinic chain wants a nightly job that pulls Claude usage figures. He asks a colleague who is an organization owner of their Claude Enterprise organization to make him a key with `read:analytics`, but the colleague can't select that scope.

Roles set the limit here. Creating an Enterprise Admin API key, the credential for managing and reporting on a Claude Enterprise organization, requires the primary owner or organization owner role. The two roles don't have equal reach. A primary owner can select any scope. An organization owner can select only Compliance API scopes, and only on a key for their own organization.

The colleague could therefore create a Compliance API key for their own organization, but the `read:analytics` key in claude.ai has to come from the primary owner. That scope also requires access to the Claude Enterprise Analytics API first.